**Claude for Microsoft 365 with Claude for Legal plugins**

Claude for Microsoft 365 is an add-in installed from Microsoft AppSource. After installation, the skills from any Claude for Legal plugin that the user has enabled become available from the sidebar via `/`, and connectors, which let Claude read from and (where scoped) write to the team's systems, are reachable from that same surface. A single thread can span Word, Excel, PowerPoint and Outlook. Claude for Legal is Anthropic's set of plugins in the `anthropics/claude-for-legal` repository.